Sofia keeps two Claude Console organizations, one for a client's booking chatbot and another for her hobby projects. She is on the Ultra plan and would like half of her $200 monthly developer allowance to go to each.

Dividing it isn't possible. Monthly API credits from a Max, Ultra, or Team plan can't be split across multiple organizations; they go to a single Claude Console organization. A plan links to only one organization, and each Console organization can receive credits from only one plan. Sofia should pick the organization she plans to build in before selecting "Link organization" under Settings > Billing on claude.ai, because she can't change the linked organization herself afterward. Switching it later means contacting support. Everyone with an API key in the chosen organization draws from the same balance.